`url_sources` is an optional parameter of the Claude API's web fetch tool that controls where fetchable URLs may come from. It can switch off any of the three allowed origins or restrict tool results to particular tools. Its keys are `user_input`, `client_tool_results` and `server_tool_results`, and each defaults to `{"type": "all"}`. Supported versions are `web_fetch_20250910`, `web_fetch_20260209`, `web_fetch_20260309` and `web_fetch_20260318`.

```json
{
  "type": "web_fetch_20250910",
  "name": "web_fetch",
  "url_sources": {
    "server_tool_results": { "type": "none" }
  }
}
```